**My understanding is that connecting Addepar lets the alts brief show real fund names where iCapital supplies only an id. Correct?**

Yes. Under the alts-brief skill in Anthropic's Claude for Financial Advisors plugin, when iCapital identifies a position only by an internal product id and Addepar is connected, Claude is told to use the fund name, strategy and vintage year that Addepar returns and to attribute them to Addepar. Without an Addepar connection, Claude labels the row with the identifier it was given, says the name isn't available, and offers to take the name from the advisor or from an uploaded statement.